**Why a subdomain is blocked although its parent domain is allowed**

A developer using Claude Managed Agents allows `example.com` in an environment with `limited` networking and expects `docs.example.com` to be reachable as well. It is not, because the list below names a single host:

```json
["example.com"]
```

Matching is exact for any entry that lacks the `*.` prefix, and only entries beginning with `*.` go beyond one host. This is the rule for the environment's `allowed_hosts` setting, which also applies to the `web_search` and `web_fetch` tools.